**A system message with no text in it**

An entry such as `{"role": "system", "content": [], "output_config": {"effort": "low"}}` in a Claude API `messages` array gives the model no words to read. Its job is to name a different effort level for the conversation from a later point onward. The request that carries it must also send the beta header `mid-conversation-output-config-2026-07-01`, and the developer doesn't edit the top-level `output_config.effort` field. Together these steps make up a per-message effort change, a beta feature of select Claude models.